**Q: Two Claude Code sessions on my machine keep replying to each other, and one runs in the background. How do I shut this down?**

You can stop a cross-session messaging exchange in two ways: end one of the sessions, or stop it from receiving messages. To end the background session, attach to it and run `/stop`.

To block incoming messages instead, set `crossSessionInbound` to `refuse`:

```json
{
  "crossSessionInbound": "refuse"
}
```

A `refuse` in `.claude/settings.local.json` applies over every other source. In `.claude/settings.json` or your user settings, the `--settings` flag and other sources can override it. A refusing session shows no visible change in `/status`, so confirm by checking the settings files that apply to it. Each delivered message counts toward usage while the exchange continues.